Kenji's recipe-costing tool for a bakery uses the Claude API with a price-lookup tool. While writing the loop, he isn't sure where Claude's tool request belongs in the history, or whose role the tool output should carry, since no person typed it.

The ordering is fixed in a tool-use conversation loop. First, append every Claude response to the history as an assistant message, before checking whether it asks for a tool. Second, if it does, run the tools and append the tool result blocks (the outputs sent back to Claude) as a user message before the next call. In Python, with a pseudo-code check:

```python
response = chat(messages)
add_assistant_message(messages, response)

# Pseudo code
if response isn't asking for a tool:
    break

tool_result_blocks = run_tools(response)
add_user_message(messages, tool_result_blocks)
```

Because the append comes before the check, the final answer also lands in the history.